**With disclaimer text kept out of the alts brief, how do readers find a platform's terms? And does a word like "estimate" get stripped too?**

Readers get a link, when one was returned. Under the alts-brief skill in Anthropic's Claude for Financial Advisors plugin, if a platform read returned a link to that platform's own disclaimer or terms page, the link goes whole into the platform's entry in the Sources line, which lists each platform read. If no link came back, the brief says nothing about that platform's disclaimer.

Words like "estimate" are kept. A figure's own qualifiers, such as an as-of date, an "estimate" or "approximately", or the platform's name for a metric, are not disclaimers and stay with the figure.